With the SCIM base URL and token copied from Claude for Government, the remaining directory sync setup happens in the identity provider rather than in the web portal. The administrator enters both values in the provider's provisioning settings, picks the users and groups that should sync, and switches provisioning on. Results show up back in the portal once the first sync completes: anyone synced but not yet linked to an account waits in a list, and the synced groups are listed on that same page under Directory groups.